**Turning a picture into a JSON object with the Claude API**

When an application needs values from an image as a JSON object with known keys, the keys can be declared up front as the fields of a custom tool. One request then carries the picture, a short text instruction and the tool definition. The arguments Claude supplies for the tool call are the extracted values. In the Claude Cookbook's Python nutrition-label example with `claude-opus-5-5`, a field is declared like this:

```python
"calories": {"type": "integer", "description": "The number of calories per serving"}
```

Such declarations live in the tool's `input_schema`, and the filled-in result arrives in the `input` of the response's `tool_use` block.